Before any sentence from Claude appears on screen, a product can confirm it against the builder's own content. That takes two steps: confine Claude's answers to material the builder controls, then check each reply against that material with the Claude API's citations feature, which can't be combined with structured outputs in one request. Anthropic names this guardrail "use sources you control," and it applies to non-promptable offerings (those with product-enforced limits) that reply in sentences.